A hotel chain froze changes to its concierge bot's skills before the holiday season by denying `aws-external-anthropic:Create*` and `aws-external-anthropic:Delete*` on the deployment role. The next morning a pipeline published a new version of a skill anyway.

The freeze missed an action. On Claude Platform on AWS, operations on an individual skill version belong to the IAM action `UpdateSkill`:

```text
POST /v1/skills/{id}/versions
DELETE /v1/skills/{id}/versions/{version}
```

Neither wildcard matches `UpdateSkill`. Denying `Create*` leaves version creation allowed, and denying `Delete*` leaves version deletion allowed. `CreateSkill` covers only `POST /v1/skills`, and `DeleteSkill` covers only `DELETE /v1/skills/{id}`.

To shut every write route under `/v1/skills`, the hotel's policy has to deny all three actions:

```text
aws-external-anthropic:CreateSkill
aws-external-anthropic:UpdateSkill
aws-external-anthropic:DeleteSkill
```